**In the Zoom plugin's S2S OAuth example, the cached token stays in Redis for its full lifetime, correct?**

Not quite: the Redis key expires 10 seconds before the Zoom token actually does. The `setToken` function in the Server-to-Server OAuth with Redis example of the Zoom plugin, a partner-built Claude plugin in Anthropic's knowledge-work-plugins repository, subtracts that buffer from `expires_in` when it sets the key's TTL (time to live):

```javascript
const setToken = async (redis, { access_token, expires_in }) => {
  // Cache with TTL (10 second buffer before actual expiration)
  await redis.setex('access_token', expires_in - 10, access_token);
};
```

The key is named `access_token`. The example lists this 10-second buffer among its benefits and says that it "Prevents race conditions".